Before recommending any add-on to her staff, an operations manager at a real estate agency likes to see the full range of what it can do. Her agents want Claude to work with their Canva property flyers, and she asks how wide its reach would be.

The Canva connector's page in the Claude marketplace answers with a list of 17 tools, the named actions it makes available to Claude. Grouped by what their names describe, they are:

- Finding and reading (6): `search-designs`, `get-design`, `get-design-pages`, `get-design-content`, `search`, `fetch`
- Importing (2): `import-design-from-url`, `get-design-import-from-url-status`
- Exporting (3): `export-design`, `get-export-formats`, `get-design-export-status`
- Folders (3): `create-folder`, `move-item-to-folder`, `list-folder-items`
- Commenting (1): `add-comment-thread-to-design`
- Generating (2): `generate-design`, `get-design-generation-job`

She can compare these six groups with the tasks her agents actually have in mind.